**Do I have to hook up Google Drive and Slack before the privacy-legal plugin will work?**

No. During setup, the cold-start-interview skill of the privacy-legal plugin, part of Anthropic's claude-for-legal GitHub repository, checks three kinds of integration: document storage (Google Drive, SharePoint), Slack, and scheduled-tasks. It then tells you plainly that you don't need all of them: "Core features work with file access alone." Features that rely on a connector you have will work, and features whose connector is missing fall back to manual steps instead of failing silently. The check exists so that you know which features will run through a connector and which will need you to do a step by hand.